**Does adding a host to the vault credential open network access to it?**

*Terse: Claude Managed Agents, cloud environment with `limited` networking, environment-variable credential. One allowlist or two?*

Two, and both are required. The credential's `networking.allowed_hosts` controls which requests use the secret. It does not control which requests are allowed out. Reachability is set at the environment level, where networking must be `unrestricted` or the host must appear in the environment's own `allowed_hosts`.

For a Notion key, put `api.notion.com` in both places:

1. The credential's `networking.allowed_hosts`, so the placeholder is replaced with the real key.
2. The environment's `allowed_hosts`, so the agent can reach the domain.

A domain missing from either layer makes the secret-substituted request fail. An `unrestricted` environment covers the second item only, so a `limited` credential still has to list the host.